The support lead at an online furniture shop brings a list of complaints to the developer who maintains their AI helper on Amazon's cloud. It forgets what customers said earlier, it needs rules, nobody can measure whether its answers are improving, and when it fails the cause is hard to find.

Each complaint lines up with a skill area of AWS Agents, a plugin in the Claude plugin marketplace for building, deploying and operating AI agents on AWS. Its listing names skills for memory, which concerns what the agent retains, and for Cedar policies, which is where the rules come in. Evaluation skills address measuring quality. For the unexplained failures, the listing names observability along with debugging traces and logs, the records of what an agent did. The developer can find the plugin at claude.com/marketplace/plugins/aws-agents.